About 320 pixels at the narrowest, and about half of the chat area's width on opening by default: an MCP App developer should design for these two widths when a view, a rendered instance of the app's UI, appears beside a Claude conversation. The user can drag the edge, so the width changes during the view's life. Both figures describe Claude's side panel on the web and in Claude Desktop, which not every organization or conversation has.